Before dialing, an owner using Anthropic's Small Business plugin gets a short briefing on each lead. It opens with the rank, contact name and company. Next come the deal's currency code and amount, its stage, and the days since last contact, followed by the most recent activity, labeled as the signal. Three talking points follow: two from email or deal context and one open question. The last line is `GOAL FOR THIS CALL:`, one sentence about advancing a stage, re-engaging or closing. The `call-list` skill calls this briefing a call card.